**`external_keys.validate()` (Claude Admin API, Python)**

`client.beta.organization.external_keys.validate()` takes the ID of a customer-managed encryption key (CMEK) that has already been registered and validates it. It is the middle step of the setup: registration comes before it, and attaching the key to a workspace comes after it. The attachment is done by the workspace update call, which receives the key's ID as `external_key_id`. Claude Platform on AWS has no validate step, and its client differs from the one shown here.

```python
# key was returned by external_keys.create(...)
client.beta.organization.external_keys.validate(key.id)
client.beta.organization.workspaces.update("wrkspc_...", external_key_id=key.id)
```